When a message to Claude is longer than the maximum input length allowed, it has to be shortened before sending. Claude signals this with the text "Your message will exceed the length limit for this chat. Try attaching fewer or smaller files or starting a new conversation." This is known as a length limit error, and its cause is the size of the message being submitted.